Two members of the same Claude Platform workspace can have identical access through an API key or `ant auth login` while meeting different restrictions in the Claude Console. One of them is a Workspace Developer. The other faces limits that exist only in the Console's interface, intended to guard against accidental viewing of session content and not to serve as a security control. That second member holds the Workspace Limited Developer role.